**Need the exact model IDs that accept `task_budget` for a config allowlist. Anyone have them?**

Task budgets, the Claude API's beta feature for giving Claude an advisory token allowance across an agentic loop, are supported on 15 models:

- Fable: `claude-fable-5-2`, `claude-fable-5-1`, `claude-fable-5`
- Mythos: `claude-mythos-5-2`, `claude-mythos-5-1`, `claude-mythos-5`, `claude-mythos-preview`
- Opus: `claude-opus-5-6`, `claude-opus-5-5`, `claude-opus-5`, `claude-opus-4-8`, `claude-opus-4-7`
- Sonnet: `claude-sonnet-5-6`, `claude-sonnet-5-5`
- Haiku: `claude-haiku-5-5`

The only 4.x entries on the list are `claude-opus-4-8` and `claude-opus-4-7`. Whichever model you pick, the request puts `task_budget` inside `output_config` and includes the beta header `task-budgets-2026-03-13`.